**In what order do events arrive in a Claude Messages stream?**

*Designing a state machine. Need the sequence.*

A streamed HTTP response from the Messages API has four stages:

1. One `message_start` event opens the response.
2. Content blocks follow, potentially several of them. Each is a `content_block_start`, potentially multiple `content_block_delta` events, and a `content_block_stop`.
3. One or more `message_delta` events report top-level changes to the message.
4. One `message_stop` event closes the response.

Let your state machine loop on stage 2 for multiple blocks and on stage 3 for repeated `message_delta` events. Some blocks arrive whole with no deltas, such as server tool results like `web_search_tool_result`. `ping` events might also be dispersed throughout, so they need to be accepted in any state.